Marisol teaches pottery and built a small class-schedule page in Claude over a weekend. Her students need a real web address to visit, and she wants some way to see what went wrong if the page breaks later.

Nimbus Land, a plugin listed in the Claude marketplace, covers both needs. Its listing describes it this way: "Deploy what you build in Claude to the web, then run it: hosting in Canada with logs, errors and builds." Deploying puts her page on the web, and the logs, error records and build information let her check on it afterward. She adds the plugin through the "Add to Claude" link on the listing and connects it to a Nimbus Land account.